`server-side-fallback-2026-07-01` is a beta header that enables server-side fallback on the Claude Messages API, and `server-side-fallback-2026-06-01` is the other accepted value. One of the two is required, and the beta goes with each request. The feature retries a refused request on another model. In the Python SDK the value goes in `betas`:

```python
client = anthropic.Anthropic()

response = client.beta.messages.create(
    model="claude-opus-5-6",
    max_tokens=1024,
    fallbacks="default",
    messages=[{"role": "user", "content": "How do I prevent buffer overflows in C?"}],
    betas=["server-side-fallback-2026-07-01"],
)
print(response.model)
```